**Troubleshooting the Agent SDK workshop's guided demo**

These entries apply to `01-guided-demo`, the Python company-briefing exercise in Anthropic's `anthropics/agent-sdk-workshop` repository.

**You are unsure how to launch it or what to do next.**
Run the launcher from the root of the repository:

```
./workshop demo
```

After each run, read the output, open `config.py`, flip the next switch, and run the command again. That cycle continues through all four stages.

**The first run only chats and looks nothing up.**
Nothing is broken. With `ENABLE_TOOLS`, `ENABLE_SUBAGENTS` and `ENABLE_MEMORY` all off, the demo is at Stage 0. That stage is the baseline, in which the agent is plain chat guided by a system prompt. Move forward by flipping the first switch.

**The agent does not remember the previous run.**
Check `ENABLE_MEMORY` in `config.py`. Remembering between runs is the capability that Stage 3 adds, and it comes from turning that switch on. To see how it is built, look at `memory.py`, which pairs a memory tool with a context-injection hook. Take the switches in order, so that memory is the last one you enable.

**An Ironvane executive appears in material about Tinplate.**
The fictional data connects the companies. Ironvane Freight Systems has a departing CPO, and that person shows up in the hiring news for Tinplate Merchant Systems. Links of this kind give the fact-checker sub-agent, one of the specialists that the main agent can delegate to, something real to confirm.